**Cleanup command after a failed Argo CD setup sync of a Claude Enterprise MCP tunnel? One-liner preferred.**

```bash
kubectl delete job,sa,role,rolebinding,netpol -n mcp-tunnel \
  --field-selector metadata.name=mcp-tunnel-setup
```

This deletes the setup Job along with the other objects that the sync left behind. The Job's log goes with it, so correct the error that the log shows before you run the command.

An object can remain afterward. In that case, remove its `argocd.argoproj.io/hook-finalizer` finalizer, for example with `kubectl edit`. Once the leftovers are gone, start a new sync. The command assumes the install name `mcp-tunnel`; if yours has another name, substitute it in the namespace and in the object name.